`@claude review always` is the comment command that starts a review and also subscribes the pull request to push-triggered reviews going forward. It belongs to Code Review, the managed service in which Claude reviews GitHub pull requests. Use it when later pushes should start reviews, for example on a high-priority pull request in a repository set to **Manual**. On a draft, the subscription takes effect once the pull request is marked ready, and pull requests from forks still need `@claude review` for each review.